"Can we just copy what the other team did?" asks a developer whose insurance-claim triage tool gets Claude through a cloud provider. A sister team calling Claude Platform got one identity approved for its entire product, and repeating those steps looks like an afternoon's work.

The sister team used the Enterprise Frontier Safeguards (EFS) path in which a single user profile covers a whole application. It's available when a platform answers No to the question about its end users and holds the key and bucket. That path is for Claude Platform.

On a cloud platform, the first move is to ask the account team, and to do so before creating any user profiles. The rule includes Claude Platform on AWS, despite the similar name. The claim-triage developer therefore creates no profile yet and sends the question to the account team.